**Q: Is there any way to see how heavy a Claude Code plugin is before I commit? And how would I spot dead weight among the ones I already have?**

Both checks are in the `/plugin` command. Before installing, open the plugin from the **Marketplaces** tab. Plugins in Anthropic's official marketplace show a **Context cost** estimate there. After installing, look at the **Installed** tab, where the **Not used recently** group lists plugins you could turn off. The check is worthwhile because an enabled plugin is part of every session: the names and descriptions of the skills, agents, and commands Claude can invoke on its own use tokens on every turn, even when nothing from the plugin runs.